**A belief worth checking:** "I'm fairly sure a bare `GET /v1/files` returns the latest Managed Agents session's outputs, since that's the most recent activity on my account. Right?"

**Reply:** No. With no `scope_id`, the Files API List operation has no tie to any particular session, and it returns every file uploaded to your account. Code that treats that unfiltered list as "what my agent just produced" is working from the wrong set of files.

For a Claude Managed Agents session's output, meaning the files it wrote to `/mnt/session/outputs/`, add the filter: `GET /v1/files?scope_id=...`. The TypeScript SDK form is `client.beta.files.list({ scope_id, betas: ["managed-agents-2026-04-01"] })`. Use the unfiltered call only when the account-wide view is what you want.